**Four misconceptions about the `thinking` field on the Claude API**

The `thinking` field of a request configures the reasoning that Claude does alongside its answer. The examples use TypeScript object syntax.

*"No `thinking` field means no thinking."* That is wrong for Opus 5+ and Sonnet 5+. On those models adaptive thinking is what a request gets when the field is left out entirely, so omitting it is the same as sending `thinking: {type: "adaptive"}`.

*"A `disabled` setting is the way to switch it off."* Claude Opus 5.6, Claude Sonnet 5.6 and Claude Opus 5.5 refuse that. They accept adaptive and nothing else, and a request that specifies `disabled` fails with a 400.

*"A token budget works everywhere."* The same three models, Claude Opus 5.6, Claude Sonnet 5.6 and Claude Opus 5.5, also answer `budget_tokens` with a 400. The budget form belongs to older models, meaning those that predate the adaptive group listed below:

```typescript
thinking: { type: "enabled", budget_tokens: N } // N is the token budget
```

*"Adaptive is only for the newest Opus."* The group is much wider. Adaptive is the setting to use on Fable, on Mythos 5/5.1/5.2, on Opus 4.6 and later, and on Sonnet 4.6 and later:

```typescript
thinking: { type: "adaptive" }
```

Two boundaries are easy to confuse here. The advice to use adaptive starts at Opus 4.6 and Sonnet 4.6, whereas adaptive as the result of omitting the field starts at Opus 5 and Sonnet 5. A request to Opus 4.6 or Sonnet 4.6 that wants adaptive thinking therefore states `thinking: {type: "adaptive"}` explicitly.